SWE-bench Multilingual was one of the benchmarks Anthropic used to test its advisor strategy, in which an executor model runs the task and consults Opus for guidance. In results reported on April 9, 2026, Sonnet 4.6 with Opus 4.6 as advisor scored 2.7 percentage points higher than Sonnet 4.6 alone and reduced cost per agentic task by 11.9%. The solo run used adaptive thinking, while the advisor run had thinking off and used Anthropic's suggested system prompt for coding. Both ran at high effort with bash and file editing tools. Scores were averaged over five trials of 300 problems across nine languages.